A slide in a Claude Slides deck is removed immediately if you press Delete or Backspace while its thumbnail has focus. Undo restores it, with Cmd+Z on Mac or Ctrl+Z on Windows, and a deck always retains at least one slide. This happens in the list of thumbnails, one of the editor areas that F6 moves to. The same list lets you browse: the Left and Right arrow keys display each slide in the editor in turn, Home and End jump to the first and last, and Return (Enter on Windows) puts you on the slide.